A travel agency's developer allowed `*.example.com` so Claude could reach a partner's regional sites, and then found that the partner's main site at `example.com` wasn't covered. That follows from how hosts are written in a domain entry, the allow or block rule managed with the Claude Tag API (beta, Claude Enterprise organizations only).

Three forms exist. A plain `example.com` matches that one host. The wildcard `*.example.com` matches every host beneath it at any depth, such as `eu.shop.example.com`, and leaves out `example.com` itself. A lone `*` matches every host. To cover the main site and the regional ones, list both forms:

```json
{
  "match": {"hosts": ["example.com", "*.example.com"]},
  "action": {"type": "allow"}
}
```

A host can't contain a scheme, port or path, so a pasted URL like `https://example.com/deals` isn't a valid host.